**`/variance-analysis` and `/reconciliation` in Claude's Finance plugin**

These two skills (written procedures Claude follows for one task each) come with the Finance plugin for Claude. `/variance-analysis` decomposes financial variances into drivers, with narrative explanations and waterfall analysis. `/reconciliation` reconciles accounts by comparing GL (general ledger) balances to subledgers, bank statements, or third-party data. Both can be typed in any chat once the plugin has been added.